**Prompt caching prices and minimum size on Claude Opus 5.5**

*My system prompt is around 400 tokens and I send it constantly to Claude Opus 5.5. Can I cache it, and what does caching cost?*

At 400 tokens it is too short. The minimum cacheable prompt length on Claude Opus 5.5 is 512 tokens.

For prompts that meet the minimum, prompt caching has separate charges for writing content into the cache and reading it back. The Claude Opus 5.5 rates per million tokens (MTok) are:

| Operation | Price |
| :-- | :-- |
| 5-minute cache write | $5 / MTok |
| 1-hour cache write | $8 / MTok |
| Cache read | $0.20 / MTok |

Compared with the $4 / MTok base input price of Claude Opus 5.5, both writes cost more, while a read costs 5% of it.